**Q: My team just got set up on Claude Platform on AWS, and I'm new to all this. Which models there will let Claude call our tools from code it writes?**

That capability is named programmatic tool calling, and Claude Platform on AWS provides it through the Messages API. You have four model families to choose from.

Claude Fable is supported in versions 5.2, 5.1 and 5. Claude Opus is supported in versions 5.6, 5.5, 5, 4.8, 4.7, 4.6 and 4.5. For Claude Sonnet, the choices are 5.6, 5.5, 5 and 4.6. Claude Haiku 5.5 completes the list.

Claude's code runs in a code execution container, so include the code execution tool, version `code_execution_20260120` or later, in your request.